**Who makes a connector available to a Claude organization**

Members of a Claude Team or Enterprise organization each use their own account to connect to a connector (an MCP server for an app or service), but that step comes second. The connector first has to be added for the organization. On both plans the person who does that is an Owner. On Enterprise plans, it can also be a member holding a custom role that includes managing the organization's libraries.